Four stages stand between a messy spreadsheet and a cleaned one: Claude first scopes the data, then detects the issues in it, then proposes fixes, and only at the end applies them. Changes to the sheet therefore come after the proposal. This sequence is the workflow laid out in the clean-data-xls skill, which Anthropic publishes in its anthropics/financial-services GitHub repository under the financial-analysis vertical plugin.